Watchlists and custom indexes follow the same create, edit and get naming pattern among the tools Claude can use with a Questrade brokerage account: `create_watchlist`, `edit_watchlist` and `get_watchlist` for the former, and `create_custom_index`, `edit_custom_index` and `get_custom_index` for the latter. Flows have a different set, made up of `create_flow`, `get_flow` and `get_flow_history`. These nine tools are part of the Questrade MCP server listed in the Claude marketplace.